Overnight, a museum's digitization pipeline turns exhibit archives into very long catalogs. Some catalogs run past 128K tokens, the regular output maximum of its model, Claude Sonnet 5.6, so the developer splits jobs and stitches the pieces together.

Nobody waits on these results, which suits batch processing on Claude Platform. In batches, the extended output beta lifts the output ceiling to 300K tokens for Claude Opus 5.5, Opus 5, Opus 4.8, Opus 4.7, Opus 4.6, Sonnet 5.5, Sonnet 5, Sonnet 4.6 and Haiku 5.5.

Model choice is the catch. The higher ceiling is not available for Claude Mythos Preview, Opus 5.6, Opus 4.5, Sonnet 5.6 or Haiku 4.5. The pipeline would need to move catalog jobs to a listed model such as Claude Sonnet 5.5 and submit them as batches with the beta.